**If we delete a banned user profile through the Claude API, does a "resolved" webhook follow?**

No. Deleting a user profile ends its open enforcement actions (restrictions or bans) without a `user_profile.enforcement_action_resolved` event. If you keep your own record of open actions, don't wait for that event to clear the entries for a deleted profile.

You can detect the deletion by retrieving the profile:

```
GET /v1/user_profiles/{id}
```

A `404` here means the profile was deleted, so have your handler treat that status as a normal outcome.

Keep in mind that organization webhooks are in beta on the Claude API and that delivery of the user profile events isn't live. Anthropic doesn't send either of the two user profile events.